**Briefing for a new team member: life with two organizations**

Our company is partway through adopting Claude Models on Google Cloud (Anthropic managed), which is the Claude API operated by Anthropic and reached through our Google Cloud project. You will see two Anthropic organizations, and here is why.

The original organization, which we use with the Claude API directly, couldn't be turned into one for the Google Cloud offering. No existing organization can. We created a second one. The two are independent, both serve traffic today, and we move workloads gradually. The original keeps its current billing.

**Getting access.** Don't ask for an API key for the new organization. Access comes from IAM roles granted on the Google Cloud project. The old API keys, workspaces and Claude Console settings didn't transfer, so anything equivalent in the new organization was recreated.

**Finding things.** A file, skill, batch or Claude Managed Agents resource that you can't find in the new organization may be in the original, where such resources stay. Include them in the plan for each workload you move.

**Understanding data handling.** Anthropic is the data processor, and the Claude API's data retention policy applies, including its model-specific requirements. Some supporting services, such as Anthropic's trust and safety systems, process data outside Google Cloud.

One model-specific rule is worth knowing. Covered Models, a group that includes Claude Opus 5.6, require 30-day retention unless an organization qualifies to use them under zero data retention (ZDR). The Anthropic account representative confirms qualification. An organization that doesn't qualify keeps ZDR workloads on a model without the requirement, or uses another way to access a Covered Model.